**When did Claude Code get built-in security reviews, and what exactly shipped?**

Anthropic introduced automated security reviews in Claude Code on August 6, 2025. The launch consisted of two features. One was a new command, `/security-review`, which a developer runs inside Claude Code from the terminal. The other was a GitHub Actions integration that reviews pull requests. With either one, developers can ask Claude to identify security concerns in their code, and they can then have Claude fix what it found.